**Q: Why do the worksheet questions in these social studies lessons keep saying "Source A" or "both sources"? It reads a bit stiff to me.**

The wording is deliberate. Anthropic's `k12-lesson-plan-creation` skill requires every guided analysis question to name its target as "Source A", "Source B" or "both sources". Its reasoning is that a student holding two sources can't act on an instruction that says "this source". A social studies lesson has 2–3 of these questions, and each one is registered in `lesson.json` under its own key, from `shared.q1` to `shared.q3`, in this form:

```
{student: <question>}
```